**One quick classification call in my Rust app should fail fast, but the rest of my Claude requests can take their time. Do I need two clients?**

One client is enough. In the Anthropic Rust SDK (currently in beta), every request has a 10-minute timeout by default, and `timeout()` changes it at two levels: on the client builder, where it sets the default for all requests, or chained onto a single call. For your case, leave the client alone and tighten just the fast call:

```rust
let message = client
    .messages()
    .create(params)
    .timeout(Duration::from_secs(20))
    .await?;
```

If you later decide the whole client should use a shorter limit, set it when building:

```rust
let client = ClientBuilder::from_env()
    .timeout(Duration::from_mins(1))
    .build()?;
```

Timeouts are among the errors the SDK retries by default, up to two times.